**Questions and answers: what follows a refusal in Claude Managed Agents**

*Does the agent keep working on the turn after a refusal?*

No. A refusal, meaning a decline by a safety classifier, finishes the turn. The session then sits idle, and your application learns of it from a `session.status_idle` event.

*Can another model be tried without my client code asking for it?*

On self-hosted Claude Managed Agents, yes. The feature is called Model fallback, and it lets your server make the request for a fallback model on your behalf. A fallback model is a different model that takes over a request that the first one refused. The capability described here applies to the self-hosted form of the product.

*My session sent three idle events that all show a refusal. Were there three refusals?*

Not necessarily. Check whether the session uses async tools. With them, subsequent idle events can restate a refusal that has already been reported. An alert, a counter, or a retry that fires on each such event may therefore act several times on one refusal.

*Which types describe the refusal data?*

The Claude API reference lists two, both under `beta/sessions/events`:

- `beta_managed_agents_session_refusal`
- `beta_managed_agents_session_refusal_stop_details`

They are separate entries from the Messages API's `refusal_stop_details`, which is listed under `messages`. Use the session types when you model Managed Agents events.

*What is the shortest correct test for a refused turn?*

Compare `stop_reason.type` and `stop_details.type` with `refusal`, and accept a match on either.